**Watching whether signing keys are being fetched**

Stefan builds monitoring dashboards for a bank's platform team. He has been grepping web server logs to guess whether Anthropic is fetching his identity providers' keys successfully.

The Claude API reports this directly. Each federation issuer, an identity provider trusted for workload identity federation, has a `poll_status` field with the live state of Anthropic's JWKS (signing key set) polling:

- `consecutive_failures` counts consecutive fetch failures since the last success.
- `last_fetched_at` is when the last successful fetch completed.
- `next_poll_at` is when the next fetch is scheduled, and is null if paused.

The field is populated on both single-issuer retrieval and list responses, including for archived issuers. Stefan's dashboard must tolerate a null `poll_status`. It is typically null for inline-key issuers, which have no polling, or when status is temporarily unavailable or polling has not started yet.